**Q: The request about my uploaded PDF succeeded, but I expected the reply as one string. How do I print Claude's summary in TypeScript?**

The reply isn't a single string. For a Messages API request that references a Files API document, the result of `client.messages.create` has a `content` property holding blocks, each with a `type`. Loop over them and print the text ones:

```typescript
for (const block of response.content) {
  if (block.type === "text") console.log(block.text);
}
```

The `block.type === "text"` check selects the blocks whose `text` you want, and the loop prints every one of them in order instead of assuming that the answer sits in a single block.